Each month, a vintage clothing seller checks on five other Etsy shops and scribbles their numbers in a notebook. One of the five has moved into furniture, so she wants to drop it and keep watching the other four.

Competitor Shop Tracker for Etsy, a plugin in the Claude marketplace, includes a skill for this called `follow-competitor-shops`. It does three things: it saves Etsy shops to follow, it shows the followed shops with their latest public figures, and it stops following a shop.

She can save her shops, ask to see them with their latest public figures in place of her notebook entries, and stop following the one that no longer competes with her. The skill is meant for when a seller wants to track, monitor or watch a competitor shop.